**How does Anthropic pitch Claude to software teams?**

Anthropic's coding solutions page, at claude.com/solutions/coding, opens with the headline "Leading AI for developers." It goes on to call Claude "the not-so-secret advantage for world class engineering teams and software companies." The intended audience is named right in that line: engineering teams and companies that build software. A short follow-up invites them to "Get complete insight into your codebase and accelerate exceptional software." These phrases are Anthropic's own positioning of Claude as a coding product, so read them as the company's description of what it offers developers.